**Question:** If I change a public method's signature in the Anthropic C# SDK and `detect-breaking-changes` doesn't complain, it still counts as breaking, doesn't it? Also, how visible should my new types be?

**Answer:** It does. The style notes in the SDK's CLAUDE.md say that changing an existing public signature is a breaking change even where `detect-breaking-changes` can't see it. An added overload usually isn't.

New types should be `internal` unless deliberately public, and `sealed` unless designed for inheritance. Tests can still reach internals in `Anthropic`, `Anthropic.Bedrock` and `Anthropic.Mcp`, because those projects grant the test project `InternalsVisibleTo`. You can add it to another project if you need it.